Toggling `caching` on the advisor tool definition partway through a conversation has two costs in the Claude API's beta advisor tool. The field controls prompt caching of the advisor model's transcript, and turning it off and on again causes cache misses. Each toggle is also an edit to the request's `tools`, and such an edit can make the next request return a 400 error. Pick the value at the start and leave it unchanged until the conversation ends.